**Our escalations channel is noisy and someone ends up babysitting it all day just in case something urgent lands. Can Claude help with that?**

Yes, this is a job for Claude Tag, which works inside the channel once you add @Claude to it. Claude Tag can read each escalation as it arrives, assess it and route it. It can also hold back on @-mentioning a person unless the escalation is a P1, the urgent level that your team wants paged. Your support team then spends less time scanning the channel for the one message that needs attention right now, since the mention tells them when it shows up.